Some requests in GoHighLevel concern something other than a workflow, and none of the other installed skills fits them. For those cases the Workflow Builder for GoHighLevel plugin in the Claude marketplace includes a skill that can read or change the non-workflow parts of GoHighLevel and display all that MakeBox is able to do in them. The skill is named more-gohighlevel-tools.